**Q: Which identity actually touches my bucket and key when Anthropic works with Enterprise Frontier Safeguards data in S3?**

Roles in your own AWS account do. With Enterprise Frontier Safeguards (beta) customer-owned storage on Amazon S3, IAM roles in Anthropic's AWS account make two calls, `sts:AssumeRole` and `sts:SetSourceIdentity`. Those calls go only to the roles that belong to this setup, in the AWS account that holds your bucket. The setup files, meaning the CloudFormation template or Terraform file, allow Anthropic's callers nothing beyond that. After those calls, Anthropic's work in Amazon S3 and AWS KMS runs as the setup's roles, and those roles are principals in your AWS account rather than in Anthropic's.